Delete Service Account Workspace Member, the Claude API's beta organization endpoint for removing a service account from a workspace, is idempotent, meaning that repeating the same request gives the same successful result. When the membership named in `DELETE /v1/organizations/workspaces/{workspace_id}/service_accounts/{service_account_id}` has already been removed, the endpoint still answers with HTTP 200. The status therefore does not reveal whether this particular call did the removing. Archived workspaces behave differently and return 400.